Gardeners upload photos of their yards to a landscape-planning app, and its developer wants a model to look at the pictures, read a long nursery catalogue, and hand back a drawn planting map.

Claude Fable 5.1 (`claude-fable-5-1`) covers the reading half. It takes text and images as input, so the photos and the catalogue can go in together. Its context window, the amount of material it can work with at once, is 1M tokens.

The drawing half needs another design, because Claude Fable 5.1 produces text only. The app can ask for a written plan that lists plants and positions, then render the map with its own code. That written answer can run to 128K tokens, the maximum output on the synchronous Messages API.